One call or two? That is the choice when handing a new agent session its opening task in the Claude Managed Agents beta. With two calls, the session is created first and a user event follows in a separate request. With one call, the opening event travels inside the create request itself. Either way an event is needed, since the session only tracks progress as a state machine and the actual execution is driven by events. The create request field that makes the one-call route possible is `initial_events`.